**My MCP server runs a background loop that requests an LLM completion from the client every minute. That's fine as long as the session is open, right?**

No. MCP proposal SEP-2260 (created 2026-02-16, Final) says that standalone `sampling/createMessage`, `elicitation/create` or `roots/list` requests, started by the server on an independent stream and unrelated to any client request, are not supported and MUST NOT be implemented. This Python pattern is the prohibited one:

```python
async def background_task():
    while True:
        await asyncio.sleep(60)
        await session.create_message(...)  # NOT ALLOWED
```

Future transport implementations are not required to support such requests either. Move the sampling call into the handling of a client request, such as `tools/call`, `resources/read` or `prompts/get`. SEP-2260 is a historical record, and the current MCP specification holds the authoritative wording.